Output verification and consensus verification are the last two parts of the checklist in `calculation-standards.md`, the calculation reference of the Pitch Agent plugin's pitch-deck skill in Anthropic's anthropics/financial-services repository. Output checks confirm that the calculated result matches the figure stated in source data, with any mismatch investigated for a methodology difference, that rounding is consistent, and that results are plausible, without order-of-magnitude errors. Consensus checks, for figures combined from several estimates, confirm that ranges include all sources, outlier exclusion is documented, midpoints are averaged correctly, and bounds are the actual min/max or a documented subset.